**Q: My company is about to start building on the Anthropic API. Will the prompts we send end up training Claude?**

By default, no. Anthropic does not use inputs or outputs from its commercial products to train its models unless an exception applies. Commercial products include the Anthropic API, Claude for Work and Claude Gov. Inputs are what you send to Claude, and outputs are what Claude sends back, so the default covers both directions.

The exception depends on your own choice. If a user explicitly reports feedback or bugs to Anthropic, for example with the thumbs up/down feedback button, or otherwise chooses to allow Anthropic to use their data, Anthropic may use those chats and coding sessions for model training.